**Troubleshooting: Claude Tag gets a 403 on a GitHub Actions request**

*Symptom.* In a Slack channel, Claude Tag reports a `403` for a GitHub Actions operation, possibly with this text:

```text
repository_dispatch is not permitted for this session type.
```

*Cause.* In a channel, Claude acts on GitHub as the Claude GitHub App, an identity with a fixed set of GitHub Actions permissions. Two operations are always refused with a `403`:

- Sending a `repository_dispatch` event, which returns the message above
- Approving a workflow run that is waiting on approval, or approving its pending deployments

*A fix that fails.* Adding `api.github.com` as a custom connector with your own token leaves the permissions unchanged. Claude's GitHub requests act as the Claude GitHub App in every case.

*Resolution for a held run.* GitHub inserted that checkpoint for a person to release. Open the repository's **Actions** tab on github.com and approve the run or deployment yourself.

*If a different operation failed.* Check the repository's access level. Where it is granted **Read-only**, Claude can read workflow runs but can't change them. Where it is granted **Read and write**, Claude can do all of the following:

- Read runs, jobs, logs, and artifacts, which lets it follow a pull request's CI and report the result
- Re-run a workflow run or only its failed jobs
- Cancel a run in progress
- Dispatch a `workflow_dispatch` workflow
- Delete runs, logs, or artifacts
- Enable or disable a workflow

The two dispatch types are easy to confuse: `workflow_dispatch` is allowed with **Read and write** access, and `repository_dispatch` is refused at either level.